**Where an Enterprise admin finds Claude Tag's model defaults**

Beatrice is an admin for an Enterprise organization at a publishing house that has Claude Tag connected. She is reviewing which models her organization uses by default and opens the Models admin page, expecting some mention of Claude Tag. A colleague's old note sent her hunting through other admin screens.

The Claude Code 2.1.319 release (November 6, 2026) added a Claude Tag row to the Models admin page. The row links to the place where Claude Tag's model defaults are managed, so Beatrice starts on the Models page and follows that link.

The row was added for Enterprise organizations with Claude Tag connected. Both conditions hold for Beatrice, and an admin who cannot find the row should check those two points first.